Claude Models on Google Cloud (Anthropic managed) and Claude Platform on AWS each receive Admin API requests at the platform's own base URL. On Google Cloud, the right one is the organization-level base URL. Authentication changes as well: requests carry the platform's credentials instead of the standard Admin API credentials, which are a Console Admin API key, an `org:admin` access token, or a personal or service account key scoped to the organization.